**Forum thread: "My approval gate opened without the user" (async tools, Claude Messages API)**

**Question.** My infrastructure assistant uses async tools: `take_snapshot` gets a `tool_result` with `"status": "running"`, and I send the outcome later under the same `tool_use_id`. Claude ended its turn with "Shall I delete the old volume?" while a snapshot ran. My code unlocks `delete_volume` when a `user` message follows that kind of question. The snapshot finished, and the gate opened. What did I get wrong?

**Accepted answer.** The message you sent has the `user` role and comes after `end_turn`, but your application wrote it to carry a late result. It must not count as the user's approval of a risky call. Checking the role can't tell those cases apart.

Here is what to send when the person does reply:

- **Snapshot unfinished.** Send their message normally. A new user message doesn't end the call, which stays running until you give it a final result.
- **Snapshot finished.** Put the result and their text in one message, result first:

```json
{
  "role": "user",
  "content": [
    {"type": "tool_result", "tool_use_id": "toolu_03", "content": "Job 5: snapshot complete."},
    {"type": "text", "text": "Yes, delete it."}
  ]
}
```

- **Snapshot finished, model is Claude Haiku 5.5.** Split them. The result gets its own request, and the person's text goes after Claude's response. Claude Haiku 5.5 disregards a late result more often when user text shares the message.

**Follow-up reply.** Look at `take_snapshot` too. In rare cases Claude calls an async tool again instead of using the late result. If a second snapshot costs money or changes something, make the handler return the job in progress or the stored result of the finished one, without starting new work.